**Q: I'm adding "Continue with Claude" to my web app. Can I make up my own permission names for the sign-in request and decide what fields come back?**

No. Signing in with Claude, a beta feature of Claude Platform, works with a defined set of scopes, tokens, and claims. Those are the values that your sign-in requests and the resulting ID tokens use. A scope says what your app asks for, and a claim is a detail about the user carried in the signed ID token. A sign-in asks for an account identifier and, if you request them, the user's email address and name. For the exact values, consult the reference titled "Sign-in scopes, tokens, and claims". Parameters can change during the beta.